**Q: We never enabled Claude on this channel directly. It just inherits "on". Why won't the Claude Tag API let me remove it?**

Inherited counts. In the Claude Tag API (beta, Claude Enterprise organizations only), a request to remove a channel usually needs Claude off. If Claude is on, whether by the channel's own setting or an inherited one, the request removes nothing and returns `400` with `slack_channel_enabled`. Turn Claude off on the channel itself, not on its workspace, and then send the removal again.

One group of organizations works differently. An organization with a restricted compliance configuration, such as zero data retention, can't turn Claude off through the API. For that organization, the request removes the channel even while Claude is on.